A CI job that installs the Anthropic CLI (`ant`) on every run with the plain install script gets whichever release is newest at that moment, because the script defaults to the latest version and upgrades when rerun. To keep all runs on one version on Linux, WSL or macOS, pass the version number to the shell:

```sh
curl -fsSL https://platform.claude.com/install/ant.sh | sh -s X.Y.Z
```

The pinning is done by the `sh -s X.Y.Z` ending.